All requests succeed now that a patch-review bot runs on `claude-mythos-5-2`, and the engineer is ready to close the ticket. Its budget alerts, timeouts and instructions, however, were all tuned on Claude Mythos 5.

Three tasks remain in a Claude Mythos 5.2 migration.

1. Re-run the effort sweep, the comparison of results across effort levels. Effort controls how deeply the model thinks. Claude Mythos 5.2 supports all five levels and defaults to `high`.
2. Re-baseline cost and latency. Prices have changed: $8 USD per million input tokens and $40 USD per million output tokens, down from $10 and $50 on Claude Mythos 5, with prompt cache reads at $0.20 rather than $1.
3. Review the system prompts, skills and other instructions carried over, since they were designed for earlier models.